Suppose you already wrap Playwright in your own code and want Claude's browser use tool to control that browser. You keep the wrapper as a backend and write a thin driver class on top: one method per action (`navigate`, `screenshot`, and `left_click`, for instance), each forwarding to the backend, plus a report of the browser's state. In both the Python and the TypeScript SDK, where the browser toolset is in beta, that driver extends `BetaAbstractBrowserToolset20260801`. A TypeScript declaration begins this way:

```typescript
class MyBrowser extends BetaAbstractBrowserToolset20260801 {
  // constructor with browserState, then navigate, screenshot, left_click
}
```